Refusal fallbacks on the Claude API let another model serve a request that the first model declined. They are opt-in, so nothing is re-served unless the developer has enabled them. Without fallbacks, a refused request simply stops, and the response has the stop reason `"refusal"`. In the Anthropic C# SDK, the beta server-side version is turned on through the `Fallbacks` property of the beta messages call, together with the `server-side-fallback-2026-07-01` beta.